**Q: Once in a while a Claude Sonnet 5.5 reply has two JSON objects in it, and my first-brace-to-last-brace substring won't parse. What's going on?**

You're catching a draft. When JSON is requested in the prompt, Claude Sonnet 5.5 occasionally writes a draft before its final JSON:

```text
Draft: {"total": 40}
Corrected:
{"total": 42}
```

A range from the first `{` to the last `}` spans both objects and the words between them. Parse the last complete JSON value in the response instead. Then confirm it has the fields you expect, and retry once if it doesn't. In testing, this approach made nearly every response usable, and it didn't change accuracy.